**Safety on the short Operations page**

Safety is the second part of the short Operations page in the Claude for Manufacturing plugin's morning-plant-pulse skill, and it always appears. It lists each machine to lock out, each diagnosis record that is safety-flagged or blocked for a missing flag, why a seized machine may be missing, and the standing lockout line. As on the full Operations page, it sits above the freshness line. The reason is the safety rule in step 7 of the daily-production-report skill, which outranks every other ordering rule.